**Branching in the unified Claude experience**

Branching, which means splitting a conversation off from an earlier point, isn't available in the unified Claude experience. The unified experience is the arrangement in which chat and Claude Cowork share one conversation. It is offered on Pro, Max, and Ultra plans across web, desktop, and mobile, and on Team and Enterprise plans where **Chat and Cowork unified** has been turned on.